**Q: What setup comes before joining in the two Zoom Meeting SDK web modes? I'm specifically wondering about preloading and about choosing the language.**

The two modes handle both differently, as the Component View skill in the partner-built Zoom plugin lays out. Client View, the full-page mode, preloads with `preLoadWasm()` and loads the language with `i18n.load()`. Component View, the embeddable mode created with `ZoomMtgEmbedded.createClient()`, does not need preloading. Its language is an init option, passed as `language` in the object given to `client.init()`. The skill's initialization example uses `'en-US'`:

```javascript
await client.init({
  zoomAppRoot: meetingSDKElement,
  language: 'en-US',
  debug: true,
  patchJsMedia: true,
  leaveOnPageUnload: true,
});
```